Key cleanup for a `limited` cloud sandbox in Claude Managed Agents (beta) splits into two jobs by owner.

- **The migration steps** find Claude credentials, identify which organization owns each one, move the listed calls out, and remove each API key that another organization owns.
- **The follow-up job** covers keys from the session's organization, which runs the session, and from its trusted organizations. It moves their remaining Claude API calls out and removes the keys, vaulted ones included.

A sandbox is clear of Claude keys only after both jobs are complete.